**Why skills, plugins, or scheduled tasks are off or missing after a move**

After moving to another computer with Claude Desktop in Claude for Government, you may find a saved skill, an uploaded plugin, or a scheduled task switched off. That is expected, and you enable whichever ones you want. If a whole kind is absent, your organization may not allow it. Administrators have a separate switch for each: **Let members create skills**, **Let members add their own plugins**, and **Scheduled tasks**. All three kinds travel in the export zip file.